Dmitri owns the root review policy of a large monorepo where many teams keep their own policy file in their subdirectory. Translation files are scattered through those directories, and he wants a root rule to decide them instead of each team's requirements.

Claude Approvals offers `nested: bypass` for this. When a rule with that setting has a `verdict` and applies to a file, it bypasses the `overwrite` rules in its own policy file and all rules in the policy files below it. To apply, the rule has to match the file through `paths`, have `enforce` as its `mode`, and have an `if` condition that is true or absent.

```yaml
# in the root .claude/approvals.yml
  - purpose: "Translation files take one person."
    paths: ["**/locales/**"]
    nested: bypass
    verdict: { claude: comments, seats: 1 }
```

Other files in the same pull request still contribute, and the strictest verdict across changed files wins.